Can previewed text from a Claude Managed Agents (beta) stream have a hole in the middle? It cannot. If the server is under load and sheds `event_delta` fragments for an event, the client receives an unbroken opening run and nothing further for that event. So appending each `delta.content.text` to a buffer keyed by `(event_id, index)`, in the order received, always yields text that matches the start of the buffered event's `content[index].text`. The ending may be missing. This property is the prefix guarantee of live previews.